**Hitting a limit in the middle of a deadline**

Late on release day, Rosa reaches her usage limit in Claude Code. She is on her company's Team plan without billing access, and her first idea is to message around until she finds whoever handles the account. The `/usage-credits` command, previously named `/extra-usage`, is meant for this moment.

For Team and Enterprise members without billing access, it sends a usage-credits request to their admin straight from the CLI. For other users, it opens the usage-credits billing settings in the browser, where they can configure credits.

At a terminal where no browser can open that page, for example over SSH, the command prints the URL. Printing it requires Claude Code v2.1.205 or later.